**I've run plenty of CI on AWS and would rather not keep long-lived credentials in GitLab. What's the AWS setup sequence for Claude Code on Bedrock?**

The Amazon Bedrock setup for Claude Code GitLab CI/CD (beta) has GitLab CI jobs assume an IAM role via OIDC, with no static keys. Four steps are required:

1. Enable Amazon Bedrock and request access to your target Claude models.
2. Create an IAM OIDC provider for GitLab, if one isn't already present.
3. Create an IAM role trusted by that GitLab OIDC provider, restricted to your project and protected refs.
4. Attach least-privilege permissions for the Amazon Bedrock invoke APIs.

At runtime, the job exchanges its OIDC token for temporary AWS credentials.